A freelance translator on a personal Claude plan made a plugin holding her glossary workflow. She wants to give it to another freelancer, but selecting **Share** shows her an offer to upgrade.

Sharing a Claude plugin with specific people requires a Team or Enterprise plan. On a personal plan, **Share** either offers an upgrade to a Team plan or doesn't appear at all. Even on those plans, **Share** reaches only members of your own organization.

For someone on a personal plan or in a different organization, the plugin file is the route that fits. She sends the `.plugin` file or a zip of the plugin, and the other freelancer adds it with **Add > Upload plugin**. It then becomes a separate plugin on that person's account.